**Q: No banner on our MCP tunnel's page in Claude Enterprise, so nothing is close to expiring, right?**

You can't conclude that. The page warns 30 days before the last valid connect token or certificate authority (CA) expires, and that rule leaves three gaps:

1. The server certificate is never covered.
2. If another install of the tunnel stack has a token or CA that lasts longer, the page stays silent while yours approaches its date.
3. With the **Your own CA** option, the CA must be replaced more than 90 days before it expires, so a warning at 30 days comes after the deadline has passed.

Because requests through the tunnel fail when any of these credentials expires, keep your own reminder for each connect token, server certificate and CA.